**How do I pull just one employee's actions out of the Claude compliance activity feed?**

Add the `actor_ids[]` query parameter to `GET /v1/compliance/activities` in the Claude Compliance API and give it that person's user ID. Only `user_...` IDs are currently supported, so an API key ID or a service account ID won't work as a filter value. If you don't know the ID, list an organization's users with `GET /v1/compliance/organizations/{org_uuid}/users` and take it from there.

You may also see `user_ids[]` used for this. It is an alias for `actor_ids[]`, offered so the endpoint matches other compliance routes. Sending both is allowed, and the two lists are merged.

```
GET /v1/compliance/activities?actor_ids[]=user_...
```